An auction house generates catalog entries with Claude Sonnet 5.5 through the Messages API and runs every reply past a strict validator. The validator requires non-blank strings, so some perfectly good replies get flagged because the reasoning text is `""`.

The rule is checking the wrong field. A thinking block, the part of a response that carries Claude's reasoning, has two fields with separate jobs. `thinking` is what a person can read: a summary when `display` is `"summarized"`, and sometimes nothing at all. `signature` is the full thinking, encrypted. An empty `thinking` string can turn up under any `display` value, and such a block is valid so long as its signature is present:

```json
{"type":"thinking","thinking":"","signature":"EqQBCgIYAhIM1gbcDa9GJwZA2b..."}
```

The validator should allow the blank string, and the app should keep the block unchanged in the conversation history.